**In the INC-2006 sample from `anthropics/oncall-kit`, the test passed locally and failed in CI because it depended on the clock, right?**

Yes. INC-2006 is a fictional test-fixture incident thread in Anthropic's `anthropics/oncall-kit` repository, and its stated root cause reads: "hermeticity bug: test read wall-clock, green local red CI." A hermeticity bug is one where a test depends on something outside its own controlled inputs, which here is the wall-clock time. The sample shows that such a test can pass on a developer's machine and still fail in continuous integration (CI). For the fix, the fictional on-call responder routes the problem to the test's owner, then resolves the incident after metrics return to baseline.